The `performance-insights` skill in Anthropic's anthropics/commerce-agents repository gives the merchant agent two rules about missing and derived data. A series the backend does not hold, which shows up as an error, an empty series, or a metric name different from the one requested, is reported as unavailable, along with the question that this leaves open. A figure the agent works out from returned data, such as a run rate, a shortfall, or a sell-out date at the current pace, is shown with its inputs beside it.